`coupling_map.py` is a script in the skill of Anthropic's single-agent-loop-kit, used during the audit step. It is run as:

```bash
python3 <skill folder>/scripts/coupling_map.py traces.jsonl
```

The input is a trace export with one line per subagent call, each holding a trace id, a timestamp and the agent name. The script reports volume, time share, the most common sequences and which pairs run back to back. `--exclude <name>` is added only if the router itself appears as an agent in the file. Without traces, the audit derives chains from the code (one agent's output is another's required input) and marks the traffic columns as inferred.